**Q: What controls the snapshots behind `/rewind` in Claude Code? I'd like to know whether I can switch them off, and back on later if I miss them.**

The setting is `fileCheckpointingEnabled`. It turns off or on the file snapshots that `/rewind` restores, so the same key serves you in both directions. Those snapshots are what `/rewind` restores, which is worth remembering before you turn them off.

You can put `fileCheckpointingEnabled` in any Claude Code settings file: `~/.claude/settings.json` for user settings, `.claude/settings.json` for the project, `.claude/settings.local.json` for local settings, or the managed settings your organization deploys.